`sandbox.credentials`, which lists the credential files and variables Claude Code protects from sandboxed commands, can go in any settings file: user, project, local, or managed. Parts of it have a narrower scope. Claude Code honors `mask` entries (which show a placeholder in place of the value), `allowPlaintextInject`, `awsPairs`, and `sigv4` only from user settings, managed settings, and the `--settings` flag. The `preset` key, which controls the locations hidden by default, has its own scope of user or managed settings.